**Is there a per-check shadow toggle in Inference hooks? I want shadow for uploads only.**

There isn't one. Shadow mode, where your AI security server returns verdicts but a deny blocks nothing, can't be limited to files. Selecting it also stops blocking prompts and tool calls.

If your Claude Enterprise organization must keep enforcing those, stay in your current **Mode** and run the trial inside the server: return `allow` for each file frame (the request that **Check files**, in beta, sends about a covered file) and log the verdict that your rules would have returned. This approach carries a risk. Failed file frames count toward the circuit breaker, and a trip also stops prompt checks. Once the logs look right, return your real verdicts.